`output_config.format` replaces `output_format` when Messages API code moves from Claude Opus 4.5 or earlier to Claude Fable 5.2. Some SDKs spell it differently:

```text
Ruby:       output_config.format_
Java, PHP:  outputConfig.format
C#, Go:     OutputConfig.Format
```

An organization using customer-managed encryption keys sends neither parameter and validates the JSON in its own code. Two related steps belong to the same migration: replace assistant prefills with system prompt instructions, and parse tool input with a standard JSON parser.